**We run self-hosted Claude Managed Agents on Kubernetes. How do I see which background workflow runs are open?**

Execute the `cma-server` binary inside the deployment with `sched` and `runs`:

```bash
kubectl -n cma-server exec deployment/cma-server -- /usr/local/bin/cma-server sched -config /etc/cma-server/config.yaml runs
```

This lists the open runs of dynamic workflows (beta), the agent-written scripts that your server executes in the background. Use it to find the session ID and run ID, which you need in order to end a run. If your server values file sets `earlierNames: true`, substitute the earlier object names in the command.